**My lead calls pre-written scripts in an Agent Skill redundant. What arguments do I have?**

*His view: Claude can generate the same code each time, so bundling it adds nothing.*

He is right that Claude could often write the script, but a ready-made one still wins on four counts. An Agent Skill can bundle executable scripts next to its instruction files, and doing so gives you:

1. **Reliability.** A pre-made script is more reliable than generated code.
2. **Tokens.** The code does not need to be included in context.
3. **Time.** No code has to be generated before the work starts.
4. **Consistency.** Each use of the Skill runs the same script.

A PDF Skill that ships `scripts/analyze_form.py`, for instance, extracts form fields through one fixed script on every use.